**Leaf version in the Access Transparency transparency log**

A leaf version is the first byte of a leaf entry, an event's record in Anthropic's Access Transparency transparency log (beta). It says which set of fields the leaf commits to, and one log can hold leaves of several versions. You do not need to track it: a verifier rebuilds the applicable entries for an event and accepts the event if its inclusion proof matches one. You do need an `axt-verify` release that rebuilds the newest version your log writes.